**Who bills the one-line summaries, and which model writes them**

The model-written lines that describe background sessions in Claude Code's research-preview agent view are billed. A summary at the end of a turn is one short request, and so is each rewrite during a long turn. Both go through your normal provider, with billing and handling governed by the session's own data usage terms. On Amazon Bedrock, Google Cloud's Agent Platform, Microsoft Foundry, or a gateway, the provider's background-task model handles them by default. To pick the model yourself on those third-party setups, set `ANTHROPIC_DEFAULT_HAIKU_MODEL`.